**`Ctrl+Enter` is supposed to send my queued messages in Claude Code immediately, but it just adds my draft to the queue. Bug?**

Probably your terminal. If it doesn't report extended keys, Claude Code receives `Ctrl+Enter` as an ordinary `Enter`, and an ordinary `Enter` while Claude is working queues the draft. Press `Ctrl+X Ctrl+S` instead, since that sequence works in any terminal. The two shortcuts are bound to the same action, `chat:sendNow`, which sends what you've queued without waiting.

Two other things are worth checking. Sending queued messages with `Ctrl+Enter` needs Claude Code v2.1.275 or later, and in shell mode (input starting with `!`) the key only queues your command.